An agent session on a self-hosted Claude Managed Agents server can pause because a tool call needs your decision. In the browser console, the session's badge reads **Idle** during that pause, so the badge may mean the next move is yours. Look for the waiting tool call's card, which offers the two choices **Approve** and **Deny**.